**Building a retry allowlist for marketplace checks**

Before editing marketplace content in response to a failed check, find out whether the cause was temporary. Host conditions qualify: `marketplace_host_rate_limited`, `marketplace_host_server_error`, `marketplace_host_timeout`, and `marketplace_host_unreachable`. So do `marketplace_validate_network_error`, `marketplace_sync_transient_fetch_budget_exhausted`, and, despite sounding permanent, `marketplace_repo_access_denied`. `marketplace_validate_deadline_exceeded` usually belongs in the group too. For these, resending the same request later might work, though success is not guaranteed. They are the transient report codes of `validate_repository` and `validate_archive` in the Claude Enterprise Plugins API.